A support technician at a furniture manufacturer gets a ticket: a supplier tried to stop the AI features in a call, yet something stayed on, and the app said nothing. She passes it to the developer, Ines, asking for a clear message.

Two callbacks of `IMeetingAICompanionCtrlEvent` in the Zoom Meeting SDK for Windows report these cases, as documented in the partner-built Zoom plugin in Anthropic's knowledge-work-plugins repository. `onAICompanionFeatureCanNotBeTurnedOff` passes an `IList<AICompanionFeature>*` of AI Companion features that cannot be turned off, which is read with `GetCount()` and `GetItem(i)`. `onHostUnsupportedStopNotesRequest()` has no parameters and signals that the host's client doesn't support stopping Notes.

```cpp
void onAICompanionFeatureCanNotBeTurnedOff(
    IList<AICompanionFeature>* features) override
{
    if (features) {
        for (int i = 0; i < features->GetCount(); i++) {
            AICompanionFeature feature = features->GetItem(i);
            // Handle each feature
        }
    }
}
```